**Q: If I raise `timeout` in my Snowflake SQL API request to 300, will the POST hold the connection for five minutes instead of dropping to a 202?**

No, those are separate clocks. The snowflake-api skill's reference in Anthropic's claude-tag-plugins repository explains that `POST /api/v2/statements` blocks for a fixed window of about 45 seconds and then falls back to `202`, whatever `timeout` says.

The `timeout` field caps how long the statement may execute, in seconds. A statement that runs past it is cancelled, with status `408`. When you omit the field, the account's `STATEMENT_TIMEOUT_IN_SECONDS` applies, and setting it to `0` requests the maximum, 604800 seconds. A value of 300 therefore lets the query run five minutes, but you would still poll for a result that takes longer than the blocking window.